**Q: What does the wage-hour-qa skill in Claude for Legal cover?**

The wage-hour-qa skill belongs to the employment-legal plugin in Anthropic's GitHub repository anthropics/claude-for-legal. It provides jurisdiction-aware Q&A on wage/hour and employment topics: classification, overtime, meal and rest breaks, leave and final pay. Each answer is aimed at a specific state or country, and the skill calls for the controlling rule to be researched and cited rather than stated from memory. According to the plugin's README, every output is a draft for attorney review and not a legal conclusion, so a lawyer reviews, verifies and decides.